Loomi Connect, a Claude marketplace plugin for working with Bloomreach Marketing and Search accounts, takes its access rules from the signed-in user's existing Bloomreach IAM (identity and access management) permissions. The listing states the limit this way: "Claude can only see and change what your user is already allowed to do." The limit applies to both viewing and changing.